Direct tool calling on the Claude API, in which Claude itself requests a tool rather than a script doing so, accepts an `input_schema` that contains a recursive `$ref` (a reference cycle). Programmatic tool calling, which runs on the code execution tool at `code_execution_20260120` or later, does not. The limit applies per tool, so the recursive tool can stay direct-only while the other tools in the same request go on being called from code. To keep it direct-only, omit `allowed_callers` or set the field this way:

```json
"allowed_callers": ["direct"]
```